**Go developer here. Our wrapper has three thinking modes: off, fixed budget, and automatic. Do all three carry over to Claude Sonnet 5.6?**

Only the automatic one does. Claude Sonnet 5.6 accepts adaptive thinking and nothing else, which means that the model itself determines when to think and how much. You have two valid ways to get it in a Messages API request. Leave the field out (it's `Thinking` in the Go and C# SDKs, `thinking` elsewhere), or set it explicitly in the request body:

```text
thinking: {"type": "adaptive"}
```

Remove the other two modes for this model. Turning thinking off isn't possible on Claude Sonnet 5.6, and neither is setting a thinking budget, and both return a 400 error. If callers used those modes to tune the amount of thinking, expose the effort level in `output_config` to them instead.